**Reusing an assessment somewhere else**

Ingrid, a lawyer at a software company, is handed a finished privacy write-up and asked whether a colleague working in another country can rely on it unchanged.

If the document came from the `pia-generation` skill, which drafts Privacy Impact Assessments in the privacy-legal plugin of Anthropic's anthropics/claude-for-legal repository, it rests on a stated assumption. The skill assumes the jurisdictional scope specified in the user's configuration. It warns that privacy rules, assessment triggers and lawful bases vary materially by jurisdiction, contrasting GDPR, state consumer privacy laws and sectoral rules.

The skill names three things to compare with the configured scope: the processing activity, the controller and the affected data subjects. If any of them falls under a different jurisdiction, the analysis "may not apply as written." Ingrid should compare those three before answering her colleague.